Only flagged posts count toward what Claude writes in Anthropic's sample budget for moderating 1 billion posts a month. With a 3% share flagged and 50 tokens apiece, the month yields 1,500 MTok (1.5B tokens). Claude Opus 5 and Claude Opus 4.8 are each estimated at $37,500 USD for that amount and Claude Haiku 5.5 at $750 USD, figures that may not match real costs. This is the estimate's output token cost.